**Which server powers Claude Code's C# plugin**

Completion, diagnostics and navigation for C# code in Claude Code come from a language server built on Roslyn. That server is called csharp-ls. The Claude Code plugin that relies on it, listed in the Claude plugin marketplace on claude.com with the identifier `csharp-lsp`, is C# LSP. The two names differ by one letter: csharp-ls is the server, and csharp-lsp is the plugin that it powers.